**`betas_disabled` with `switch` set to `on`**

When a `not_requested` line in the Claude Desktop diagnostic report has the reason `betas_disabled` and `switch` is `on`, the device's own Claude Code managed settings or a compliance policy turn experimental betas off, which takes priority. The line concerns the provider's Auto mode review on an LLM gateway deployment. Ignore it if a `requested` line follows. If none follows, check whether the device's Claude Code managed settings set `CLAUDE_CODE_DISABLE_EXPERIMENTAL_BETAS`.